**Two perspectives on Qualified Health's Claude deployment in Texas**

Anthropic's customer story on Qualified Health and the University of Texas (UT) System quotes two leaders about the same platform, which was built with Claude Sonnet 4.5 to identify patients who qualify for evidence-based care. One speaks for the company that built it, the other for the health system that uses it.

**The builder: Justin Norden, MD.** Norden is co-founder of Qualified Health, and his remarks on choosing a model center on risk. "Safety is non-negotiable in healthcare," he said. Anthropic, in his words, "has been a clear leader in building models with strong safety foundations," and he counted that as an important factor when Qualified Health settled on Claude.

**The health system: Dr. Peter McCaffrey.** McCaffrey is Chief Digital and AI Officer at the University of Texas Medical Branch (UTMB) and chairs AI work across all UT System health institutions. His remarks center on capacity and reach. Commenting on the platform's heart failure findings, he said the benefit of improved pharmacologic management for many such patients is well known, yet clinicians lack the bandwidth to examine medication practice across a population. For that reason he saw the findings as "a great example of AI actively augmenting the clinical workforce."

**Where the emphasis differs.** Norden explains why a particular model was trusted for clinical use. McCaffrey explains why scale matters to a system that views itself as responsible for all Texans, across the state's geographic, medical, and socioeconomic diversity. "Being able to scale that intelligence, that clinical reasoning, to everyone, everywhere is a really inherent social good," McCaffrey said.